**Where to send a validated vulnerability in the Claude for Teachers skills**

Someone who has validated a vulnerability in the functionality of Anthropic's agent skills for K-12 teachers is asked to file it on HackerOne, where Anthropic manages its security program. The address of the submission form is https://hackerone.com/4f1f16ba-10d3-4d09-9ecc-c721aad90f24/embedded_submissions/new. This request appears under the heading "Reporting Security Issues" in SECURITY.md, the security policy of the Anthropic-maintained GitHub repository anthropics/k12-teacher-skills.